The risk of misuse is Anthropic's stated reason for restricting who first gets its strongest cybersecurity models. In its view, their markedly stronger security capability, and exploit reasoning in particular, has the greatest potential for misuse in security. Anthropic therefore routes initial access through Project Glasswing to only a small number of partners. The models under this restriction are Claude Mythos Preview and, after it, Claude Mythos 5.